**I swapped in a new key for a region and it's still pending. Which key is actually being used right now?**

Look at `effective_external_key_id` in that region's status. In Google-managed data controls, the beta Claude API settings for Claude on Google Cloud's Agent Platform, this field of the `cmek` (customer-managed encryption key) region status holds the ID of the External Key (`ekey_...`) that the region applies at the moment. While a replacement key is `pending` or `failed`, it holds the previous key, so it can differ from the configured key listed for the region in `external_key_ids`. The value is `null` when the region applies no key at all.